**Where to find help writing an Agent Skill**

Two kinds of help exist for someone authoring an Agent Skill, the folder format that packages domain expertise for AI agents. To learn what makes a skill work well, the reference is Anthropic's "Skill authoring best practices" guide. To be walked through the creation steps themselves, a user can turn to a tool that is itself a skill: skill-creator, which Anthropic keeps in its public skills repository.